**Finding subagent and Code Mode work in a trace**

A subagent's API calls and tool calls don't appear directly under the root span of a Claude Code trace (tracing is in beta). Its `claude_code.llm_request` and `claude_code.tool` spans sit inside the call that spawned it, which is a call to the Agent tool or the legacy Task tool. Calls made from code in Code Mode are placed inside the `REPL` tool's call. In both cases the parent is that call's `claude_code.tool.execution` span.